**Q: We're adding consumer cases next semester, but that area isn't in our clinic profile yet. `/legal-clinic:build-guide` will refuse to write the guide until it is, won't it?**

A: It won't refuse. This skill from Anthropic's legal-clinic plugin (claude-for-legal repository) checks the practice areas listed under `## Clinic profile` in the clinic's CLAUDE.md. If your chosen area is missing, it still writes the guide but gives a warning: the student-facing skills won't route intakes to that area until the profile lists it. You can add the area later with:

```
/legal-clinic:cold-start-interview --redo
```